A .NET scheduling tool for a theater company is gaining a feature that drafts rehearsal notices with Claude Opus 4.6 on Amazon Bedrock. Its developer wants a clear failure at startup when a machine has no AWS credentials, and she can't see where the region gets set.

In Anthropic's C# SDK, `AnthropicBedrockClient` from the `Anthropic.Bedrock` namespace is built from the awaited result of `AnthropicBedrockCredentialsHelper.FromEnv()`. That result may be null, so `?? throw` provides her early failure. The default credentials read the region from the `AWS_REGION` environment variable.

```csharp
using Anthropic.Bedrock;
using Anthropic.Models.Messages;

AnthropicBedrockClient client = new(
    await AnthropicBedrockCredentialsHelper.FromEnv()
    ?? throw new InvalidOperationException("AWS credentials not configured.")
);

var response = await client.Messages.Create(new MessageCreateParams
{
    Model = "us.anthropic.claude-opus-4-6-v1",
    MaxTokens = 256,
    Messages = [new() { Role = Role.User, Content = "Hello, world" }],
});
```

The `us.` prefix selects the US regional endpoint (CRIS) on `bedrock-runtime`, so `AWS_REGION` needs a covered region such as `us-west-2`. Models numbered 4.6 or lower don't support API version `2026-10-21` on Bedrock, so she uses an SDK version from before that default.